Omission and `null` mean different things in an update sent to the Claude Tag API, the beta API for Claude Enterprise organizations that configures Claude in Slack. An omitted setting retains its current value. A setting sent as `null` is cleared, so the Slack channel or workspace inherits it again. A clear can loosen limits: removing a stored `false` can turn Claude on. The guest policy, which governs Claude while a Slack guest is present, carries a similar risk, since clearing `restrict` can let Claude answer with a guest in the channel.